When Anthropic terminates the inner TLS session of an MCP tunnel, it verifies the server certificate that belongs to the gateway. The reference for that check is the public CA (certificate authority) certificate registered for the tunnel. Supplying it is the job of Create Tunnel Certificate, a deprecated beta endpoint in the Claude Admin API that will be removed after a migration window.